After a developer changes which Claude model her real-estate listing assistant uses, some chats begin failing. Only conversations in which the app adds a late operator instruction to the message list are affected, and the response is a 400 error:

```
role 'system' is not supported on this model
```

The app is using mid-conversation system messages, which are `{role: "system", ...}` entries appended to `messages` in the Claude API. This feature is model-gated: some models accept it, and unsupported models reject the request with that 400 error. Adding a beta header is not the remedy, since the feature needs none and runs through the regular `client.messages.create` in the TypeScript SDK. To keep appending these instructions, she sets `model` to one that supports mid-conversation system messages.